A pharmacy franchise adds a Slack workspace for a new region inside its company-wide Slack Enterprise Grid, which an owner connected long ago. The onboarding tool begins by looking the workspace up, gets `404`, and aborts with "not ours."

The tool's conclusion may be wrong. In the Claude Tag API (beta, Claude Enterprise organizations only), a workspace owned only through a Grid returns `404` until it is set up, meaning until Claude Tag holds a settings record for it. Three requests behave this way: filtering List Slack Workspaces by the workspace's Slack ID, listing its channels, and looking up a channel in it that isn't set up.

The tool can continue past the lookup. Calling Set Up Slack Channel with Slack's own workspace and channel IDs still works for that workspace, and it also sets the workspace up with no settings.